An ablation shows whether an eval is worth hill-climbing for a given part of a Claude-powered app. Turn off the mechanism that you intend to tune, such as a memory store the agent writes to or a tool it should call, and run the eval again. The mechanism has to drive the score for the eval to be useful. When the score barely drops with it disabled, the eval is not measuring that mechanism, and no amount of tuning will appear in the results.